`building-pigment-frames` is the skill in the Pigment plugin for Claude that deals with Pigment Frames. A Frame is a full-page, custom-coded visualisation that reads Pigment data, and it can be made with JavaScript, canvas or inline SVG. The skill is meant to be used whenever a Frame is being built, updated or troubleshot.